So that a student can work a math item from text alone, a figure on the handout carries two pieces of wording inside its inline `<svg>`. One names what is shown in the terms the item is read in, and the other supplies the detail needed to work the item:

```html
<title id="i1-t">[what the figure shows, in the terms the item is read in]</title>
<desc id="i1-d">[enough detail to work the item from this text alone]</desc>
```

The `<svg>` element links to both through `aria-labelledby="i1-t i1-d"` and is marked `role="img"`. Anthropic's `k12-check-for-understanding` skill, in `anthropics/k12-teacher-skills`, uses this pattern in its student template.